`## Side` is the heading in the practice profile that the `/claim-chart` skill in Anthropic's claude-for-legal repository reads for its default posture in civil mode. The value `plaintiff` defaults to mapping the prima facie case, which means proving the elements. The value `defense` defaults to mapping gaps and affirmative defenses, which means disproving or avoiding the elements. Claude is told to confirm that the posture matches the matter before starting.